The cache-write premium is the extra amount that Claude prompt caching charges, relative to base input price, for creating an entry. Its size follows the TTL (time to live) of the entry. A write costs 1.25× with the 5-minute TTL and 2× with the 1-hour TTL. In return for the higher price, a 1-hour entry survives the gaps in bursty traffic. It also has more cost to recover, so it needs more reads than a 5-minute entry to pay off.